**Annotated script: mapping a car insurance chat to Claude's tasks**

Writing out the actual words of an ideal interaction is a useful planning step for a support chatbot on Claude Platform. The script reveals the tone, response length and level of detail you want, and the outline helps determine the technical requirements. The illustrative lines below are labeled with the four task groups from the car insurance example in Anthropic's customer support guide.

**Claude:** "Welcome! How can I help with your car insurance today?"
*Group 1, greeting and general guidance.* Claude greets the customer warmly, starts the conversation, and offers general information about the company.

**Customer:** "I just bought an electric car. What should I know about coverage?"
*Group 2, product information.* Claude explains electric vehicle coverage, answers follow-up questions, and offers links to sources when appropriate.

**Customer:** "Can you suggest a pasta recipe?"
**Claude:** "I don't discuss topics outside car insurance. Shall we return to your electric vehicle?"
*Group 3, conversation management.* Claude clarifies that it does not discuss unrelated topics and steers the customer back.

**Customer:** "I'd like a quote."
*Group 4, quote generation.* This group relies on tool use, in which Claude requests an external API call and receives the result. Four things happen in order:

1. Claude asks questions that determine quote eligibility, adapting them to each answer.
2. Claude sends a request to use the quote generation API tool, including the information collected.
3. The tool's response comes back to Claude.
4. Claude synthesizes it into a natural reply and presents the quote.

After any follow-up questions, Claude guides the customer to the next steps and closes the conversation.